An IT administrator keeps an inventory of every add-on that staff connect to Claude, with a line recording how many tools each one brings. The community team has asked for the one that links their Gainsight customer forum, and she needs the count and a quick way to summarize it.

The plugin is Gainsight (Customer Communities), also called the Gainsight Community MCP, which connects a Gainsight Customer Community to Claude. Its Claude marketplace page lists 13 tools. Their names fall into three groups according to the prefix each one starts with:

- Four begin with `admin_`, such as `admin_user_overview`.
- Six begin with `analytics_`, such as `analytics_audience`.
- Three begin with `search_`, such as `search_unified`.

Her inventory line can read 13 tools in total, made up of four admin, six analytics and three search. The analytics group is the largest and the search group is the smallest.